A research agent finishes Monday's session with notes that Tuesday's session should build on. Claude Managed Agents supports this by letting the agent write text documents into a collection and read them again in later sessions. That collection is a memory store. Running tool calls on your own infrastructure does not rule it out: with memory stores in self-hosted sandboxes, your worker brings the store down into the sandbox and then syncs the contents back.